A tooling developer at a game studio wrote her startup script to wipe the environment and call a Claude Code install that she keeps on each Mac. She now wants the desktop app's coding sessions to use the script.

Both habits need to change for Claude Desktop on 3P. A corporate launcher, the organization's program that starts Claude Code, must pass on the environment variables that it receives. If it drops them, some of the "Always applied" keys never reach Claude Code, and some Claude Code features that those variables switch off remain on.

The launcher must also run the Claude Code engine at the path that Claude Desktop passes to it, following the launcher contract, and not her separate copy. For a launcher on the device itself, Claude Desktop accepts only the Claude Code version that it passed.